The platform team at a car-rental company placed all of its Google Cloud projects under VPC Service Controls years ago. Now a developer building a counter-staff assistant wants Claude Opus 5.6 through Claude Models on Google Cloud (Google managed), the offering Google operates in Agent Platform, and is estimating how long setup will take.

The estimate needs one more task. Claude Opus 5.6 returns a 403 error until data sharing is on, unless the project is approved for zero data retention, and VPC Service Controls blocks data sharing by default. When it protects your project, the route forward is to file a support case with Google Cloud asking to allow data sharing. Keep in mind what the setting does: it gives Anthropic access to your prompts to Claude Opus 5.6 and to the model's responses.